**Funny thing: I listed the workspaces for a service account and the top entry is a membership nobody on my team set up. It says `implicit: true`. What am I looking at?**

That entry is the service account's implicit membership in the default workspace. The Claude API's beta List Workspaces For Service Account endpoint, `GET /v1/organizations/service_accounts/{service_account_id}/workspaces`, includes it when the account has no explicit default-workspace membership. In that case the implicit membership, marked `implicit: true`, is returned as the first entry on the first page of results. One side effect concerns page size: with `limit=1`, the first page may hold up to 2 entries, the implicit one plus one explicit membership.